A `410` error in a log tool or SIEM (security information and event management system) that collects Claude for Government events is the response that one retired address has given since release 2026.11.24.1. Before that breaking change, the address answered with an empty list of events. It is the old Compliance API address of Claude for Government Web, and the fix is to switch the tool to the current Compliance API with a new key.